**Turning off server review of auto mode actions, and the date that changes it**

Oleg, a DevOps engineer, wants Claude Code on his workstation to stop asking the server to review the actions it takes in auto mode. He also needs to know whether the change will survive future upgrades.

The environment variable `CLAUDE_CODE_AUTO_MODE_SERVER` controls whether Claude Code asks the server for that review, and `0` stops it from asking:

```bash
export CLAUDE_CODE_AUTO_MODE_SERVER="0"
claude
```

The variable requires Claude Code v2.1.271 or later. On a direct connection to the Anthropic API, the requirement rises to v2.1.281 or later.

The opt-out has an end date for Oleg's machine. From February 16, 2027, Claude Code v2.1.345 or later ignores the `0` value outside cloud sessions, and a session on his workstation is outside them.